**Q: What's the checklist Anthropic needs completed before EFS access is granted? I assumed signing the terms was the whole thing.**

Signing is one of two items. For Enterprise Frontier Safeguards (EFS, in beta) on Claude Models on Google Cloud (Anthropic managed), access arrives only when both of these are true:

1. You have accepted the EFS terms.
2. Anthropic holds a record that your organization doesn't process protected health information (PHI).

With the terms accepted but no record in place, the organization still has no access. Think about the second item before you supply it, because it has a consequence: the record rules out HIPAA readiness for that organization. Workloads with PHI belong in a separate organization that has HIPAA readiness turned on.